**`agent_with_overrides` keeps changes local to one session**

`agent_with_overrides` is the form `{type: "agent_with_overrides", id, version?, ...}` for a session's `agent` field in Claude Managed Agents (beta, header `managed-agents-2026-04-01`). It overrides `model`, `system`, `tools`, `mcp_servers` or `skills` for that session only. Outside this form, those five fields live on the agent and are not part of the CreateSession body.

```json
{
  "agent": {
    "type": "agent_with_overrides",
    "id": "agent_abc123",
    "system": "Reply with a bulleted summary."
  },
  "environment_id": "env_abc123"
}
```